**Command chaining**

Command chaining is a composition pattern for Claude Code slash commands in `advanced-workflows.md`, a reference in the command-development skill of Anthropic's plugin-dev plugin. Individual commands stay simple and do one job, while a composition command, also called a meta-command, orchestrates them. The "Prepare for code review" example runs five commands in sequence and then compiles the results into review materials:

```markdown
1. Format code: /format-code
2. Run linter: /lint-code
3. Run tests: /test-all
4. Generate coverage: /coverage-report
5. Create review summary: /review-summary
```